**Q: I keep seeing the phrase "remote MCP server." Is that a different thing from the MCP servers people run on their laptops?**

The two work in similar ways, and the difference is where the server is hosted. MCP stands for Model Context Protocol. A local MCP server runs on your own machine, while a remote MCP server is hosted on the internet. Like a local one, a remote MCP server exposes tools, prompts and resources, and Claude can use them to perform tasks on your behalf. This extends an AI application beyond your local environment to internet-hosted tools, services and data sources. Verify the authenticity of any remote server before you connect, and use only servers from trusted sources.